**Claude sent three bash commands in a single response. I figured I'd send each output back in its own message. Is that right?**

No, return them together. With the Claude API's bash tool, every `tool_use` block (a request from Claude) gets exactly one `tool_result` block, and all of those go in the next `user` message. Run the commands in order in the same session. Each result names its request through `tool_use_id`. In Python, inside the loop over `response.content`, where `content` is the block and `result` is its output:

```python
tool_results.append(
    {"type": "tool_result", "tool_use_id": content.id, "content": result}
)
```

Initialize `tool_results = []` before the loop, and build one message after it:

```python
message = {"role": "user", "content": tool_results}
```

Three commands thus produce three result blocks in a single `user` message.